**Pre-migration checklist: Claude Opus 5 to Claude Opus 5.6**

- [ ] **Record the timeline.** Claude Opus 5 was released July 24, 2026 and now has the status Active (legacy). It still works, and retirement is not sooner than July 24, 2027.

- [ ] **Write down the reasons to move.** Claude Opus 5.6 is the current Opus model, and developers on Claude Opus 5 should consider migrating to it. Base prices drop from $5 input / $25 output per million tokens to $4 / $20, and the reliable knowledge cutoff advances from May 2026 to Oct 2026.

- [ ] **Find calls that leave effort unset.** On the Claude API the effort parameter defaults to `high` on Claude Opus 5 but to `medium` on Claude Opus 5.6, so those calls change level with the model. Claude Fable 5.2 shares the `high` default; Claude Sonnet 5.6 and Claude Haiku 5.5 share `medium`. Models that list no default don't support the parameter.

- [ ] **Review assumptions about thinking.** Adaptive thinking means the model chooses how much to think, steered by effort, unlike the manual `budget_tokens` mode (extended thinking) of earlier models. Claude Opus 5 has adaptive thinking, as does Claude Haiku 5.5. On Claude Opus 5.6 it is always on, as it is on Claude Fable 5.2 and Claude Sonnet 5.6.

- [ ] **Flag very long batch outputs.** The `output-300k-2026-03-24` beta header lifts the Message Batches API limit to 300k output tokens for Claude Opus 5.5, Opus 5, Opus 4.8, Opus 4.7, Opus 4.6, Sonnet 5.5, Sonnet 5, Sonnet 4.6 and Haiku 5.5. Claude Opus 5.6 does not appear in that list.